Missing records alone don't excuse a certificate on a Claude Enterprise MCP tunnel. Two more things are required. A running proxy must possibly still serve that certificate authority (CA), and one of the additional-CA cases must fit: the CA was lost, its replacement failed or isn't finished, an install prints nothing or an unlisted fingerprint, or you went back to the old CA. With all three met, the CA, old or new, explains a single certificate. The tunnel check's step for this is "Allow for a CA that you have no record of."